Yusuf has just set up a fresh Linux server for his robotics team, and the list of saved conversations won't load from it. A teammate sends him a log line that ends in `no_list_in_force`.

The line is from Claude Desktop's `main.log` in the device's logs directory. For a Linux or macOS SSH host, the newest line containing `[SSH] Whether conversations on <host> may be resumed here:` ends in the result. Before version 18.19841.0, it contains `[SSH] Whether Claude Code on <host> goes to Amazon Bedrock and is held to it:`.

`no_list_in_force` means that no provider list is in force on the host. Either its managed settings lack both `"parentSettingsBehavior": "merge"` and an `allowedProviders` list, or a launcher that starts Claude Code doesn't pass on every option. Yusuf checks for both causes.